An excluded organization, for tenant usage keys (beta) in Claude for Government, is one whose usage these keys don't return. Unless **Tenant usage keys** is locked on for the tenant, either of two states on the organization's own **Config** page excludes it. The first is **Tenant usage keys** saved as off. The second is **Analytics API** saved as off, when the tenant hasn't locked **Analytics API** on and **Tenant usage keys** isn't saved as on. An **Analytics API** setting that is off only by default, or off from the tenant, excludes nothing.